**`src/app.ts`, the API core of the Chat SDK quickstart**

`src/app.ts` is the platform-neutral API core of the Chat SDK × Claude Managed Agents quickstart, a browser research analyst at `managed-agents/chat-sdk` in the anthropics/claude-quickstarts repository. It is one Hono app, and it exposes four routes:

```
/api/chat
/api/sessions
/api/history
/api/activity
```

Since the core is tied to no particular platform, the app runs anywhere that can host a Hono app. `/api/chat` stays open for the whole turn, so request duration is the binding constraint on a host.